The Model Context Protocol (MCP) Governance Working Group has limited authority over pages owned by someone outside the group: it may propose a change to the owner, and the owner makes the decision. Individual Code of Conduct incidents fall entirely outside its remit, and their handling takes place elsewhere in the project rather than in this group.